**Q: Autocomplete shows four nearly identical `BetaManagedAgentsMcpOAuth...Params` classes. Which goes with which?**

They form two pairs in the Anthropic Java SDK, one for creating an MCP OAuth credential in a Claude Managed Agents vault and one for updating it. In each pair, the first class is passed to `.auth(...)` and the second to that class's `.refresh(...)`.

| Beta call | `auth` class | `refresh` class |
|---|---|---|
| `credentials().create` | `BetaManagedAgentsMcpOAuthCreateParams` | `BetaManagedAgentsMcpOAuthRefreshParams` |
| `credentials().update` | `BetaManagedAgentsMcpOAuthUpdateParams` | `BetaManagedAgentsMcpOAuthRefreshUpdateParams` |

Both update classes have `Update` in the name. The create-side refresh class is the one that's easy to misread, since it's called `BetaManagedAgentsMcpOAuthRefreshParams`, with no `Create` in it. The create pair goes inside `CredentialCreateParams` and the update pair inside `CredentialUpdateParams`, both reached through `client.beta().vaults().credentials()`.